**Q: MCP tasks: what abuse signs should a server watch for?**

SEP-1686 (Tasks), an MCP proposal created 2025-10-20, says that receivers, meaning the parties that handle task-augmented requests, SHOULD monitor for suspicious patterns. It names two examples: many failed task lookups and excessive polling. Failed lookups are worth watching because the same proposal warns that, without session or authentication binding, task results may be accessible to any requestor that can guess the task ID. Polling appears again in its rate-limiting advice, which asks receivers to limit status polling to prevent denial of service.

This guidance is at SHOULD level. It describes the experimental tasks feature of the `2025-11-25` MCP specification as accepted, and SEP-1686 doesn't reflect protocol changes made after it was finalized.